Claude doing the work and a person checking it is the arrangement at the third of four levels of AI maturity for investment firms. Workflows at this stage have been rebuilt by departments as plugins or managed agents, each tied to a key performance indicator (KPI). A firm advances once evals (evaluations) show the agent meeting the owner's standard and once governance settles who publishes skills, which data each workflow reaches and who owns the results. Anthropic's guide "The AI Investment Firm" calls this level of its AI maturity curve "Department KPIs".